# Design note: which model a Claude Code workflow agent runs on

Dynamic workflows in Claude Code are scripts that spawn many subagents, and they have no model-selection scheme of their own. For each workflow agent, Claude Code follows the same order it uses to pick a model for any subagent. Two points connect that order to workflows:

- When the script names a model for a stage, that model counts as the per-invocation model in the order.
- When nothing else assigns a model, the agent runs on the model of your session.

An `availableModels` allowlist can interfere with the first point. If the allowlist blocks the model a script requests for an agent, that agent runs on a substituted model, chosen by the substitution rules that apply to subagents.

Model choice matters because of volume. A workflow's many agents can together consume meaningfully more tokens than the same task done in conversation, and every run counts toward the plan's usage and rate limits.

Two habits give you control over the model cost, one for each point above. The first concerns the session fallback: if you usually switch to a smaller model for routine work, check `/model` before a large run so you know what unassigned agents will inherit. The second concerns stages: since Claude writes the script from your description, ask in that description for a smaller model wherever a stage doesn't need the strongest one. For example:

```text
Run a workflow that audits this repository for bugs. Use a smaller model
for the stage that lists candidate files.
```